Marcus keeps the books for his sister's bakery. He asked only for the next tax installment, and he wonders why the estimate also carries a note about last year's taxes.

That note is required. The tax-season-organizer skill in Anthropic's small-business plugin tells Claude to always note the safe harbor rule in its output. That rule, as the skill's 2025 reference states it, sets the payment level that avoids underpayment penalties: total estimated payments of at least the lesser of 100% of prior-year tax liability (110% if prior-year adjusted gross income exceeded USD 150,000) or 90% of current-year tax liability.

One side of that comparison rests on last year's numbers, and the skill says the user's accountant should confirm the prior-year tax figures. Marcus should take them to the bakery's accountant.